**Q: I'm building a Linux meeting bot with the Zoom plugin, but I want Zoom to do the recording in its cloud. Does the bot still handle the media?**

No. The Meeting SDK Bot (Linux) guide in the Zoom plugin, a partner-built Claude plugin in the anthropics/knowledge-work-plugins repository, splits the work when the requirement is Zoom-managed cloud recording instead of raw media capture. The Meeting SDK is used only for the bot that joins the meeting as a visible participant. The recording workflow moves to the plugin's API and webhook skills, `zoom-rest-api` and `zoom-webhooks`. The REST API creates the meeting with automatic cloud recording enabled, a webhook announces that the recording is complete, and the recordings endpoints supply the files.